Ingrid, a technical writer, wants Claude Code's replies tidied on screen as they arrive, not after the whole answer is done. Until now she has pasted finished replies into a cleanup script.

The `MessageDisplay` hook event runs while an assistant message streams to the screen. Claude Code displays a message in increments: each time a batch of newly completed lines is ready to render, the hook runs once with those lines, and Claude Code renders the hook's replacement text in their place. The lines arrive in the `delta` input field, and the replacement goes back as `displayContent`.

In an interactive session a long message produces several calls, while a short one may produce only one. Ingrid's script therefore shouldn't expect a particular grouping of lines; it tracks progress with `index` and with `final`, which is `true` on the last batch.